Three minutes into a market-research job, an analyst's lead agent spawns a helper, and the helper's timer reads zero. He had started a fresh stopwatch for each agent, so late helpers could not see how long the requester had already waited.

The fix appears in the Claude Cookbook notebook "Multi-agent teams under latency pressure and budgets" (Python, Messages API, published September 18, 2026). Its `create_subagents` handler, the tool the lead calls to spawn helpers, passes each helper the same `clock` object the lead uses, along with the same `show_clock` flag that decides whether a clock line is appended before each API call:

```python
coro = run_agent(
    hub,
    clock,  # the TEAM clock
    h,
    ...
    show_clock=show_clock,
    max_turns=15,
)
```

A helper's first clock line therefore shows the team's elapsed time, such as `[elapsed 182s]`, not 0s. In a run without a clock, neither lead nor helpers see one.